Keeping a device on an organization's Claude Desktop 3P settings takes more than saving them in a browser. Controls on the device, on the network, and at the inference provider are added separately, and the ones an organization wants should be in place before the first sign-in. The reason is a limit of the Enterprise Admin Console: by itself, it doesn't hold a device to the settings it delivers.